Anything able to write to user-visible input can forge text inside user or tool content. That is the weakness of placing operator instructions in a user turn of a Claude API conversation, the approach known as the `<system-reminder>` pattern. An operator channel that cannot be spoofed exists and has an identical caching profile. Where model and platform support it (Claude Sonnet 5 does not), that channel is the mid-conversation system message, a `role: "system"` entry in `messages[]`.